A price tracker's allowlist approves `example.com`, yet the developer's own page-loading code receives that bare text with no `https://`. He expected a completed address.

With the browser toolset in the Anthropic Python and TypeScript SDKs (beta), Claude can omit the scheme in a `navigate` call, and your `navigate` method gets the URL just as Claude wrote it. If your URL policy added `https://` for its own check, that change doesn't carry over. Repeat the same test in `navigate`, so the browser opens the very URL the policy judged:

```python
SCHEME_PREFIX = re.compile(r"[a-z][a-z0-9+.-]*:", re.IGNORECASE)

url = input.url
with_scheme = url if SCHEME_PREFIX.match(url) else f"https://{url}"
```

Here `input` is the `BetaBrowserNavigateInput` passed to `navigate`. Its `url` can also be `"back"`, `"forward"`, or `"reload"`, so handle those values before applying the test.